Kenji is prototyping a question-answering tool over his startup's large database. To choose which columns to show Claude, he matches keywords from the question against column names, and the list of special cases keeps growing.

Embeddings, numeric vectors that let texts be compared by similarity, fit this job. For Retrieval Augmented Generation (RAG) over a schema, meaning retrieval of only the relevant schema details for each question, the Claude Cookbook guide "Text to SQL with Claude" (published September 23, 2024) builds a simple Python `VectorDB` class on VoyageAI embedding models. These calls create the client and embed text:

```python
import os
import voyageai

client = voyageai.Client(api_key=os.getenv("VOYAGE_API_KEY"))
embedding = client.embed([query], model="voyage-2").embeddings[0]
```

The class keeps the client as `self.client` and uses `voyage-2` for both schema descriptions and user questions. Kenji needs the `voyageai` package and a `VOYAGE_API_KEY` environment variable, separate from `ANTHROPIC_API_KEY`.